Automatic action item discovery and task syncing become available in one Claude marketplace plugin when the user links it to their work tools. MCP is the means of connection, and the tools to link are the user's chat, email, calendar, knowledge base, and project tracker. The plugin offering this setup is Productivity, which also manages a markdown task list.